**Couldn't everything from an eval run go into one big log? Scores, conversations, failures, the lot.**

The `/claude-api build-eval` layout splits a run on purpose, separating what can be scored from what can't:

- `results.jsonl` has one JSON object per case, including its grade.
- `traces/<id>_rep<k>.json` has the complete conversation for that case and repetition.
- `errors.jsonl` is a sidecar with one line for each attempt that failed before it produced a scorable output.

Keeping failures in the sidecar stops infrastructure problems from being scored as mistakes by your Claude app. They remain visible, though: the report displays each variant's error count beside its case count, so a variant that lost many attempts to errors is easy to spot.